**`projectDelete`, `projectUnarchive` and milestones in Linear**

`projectDelete(id)` moves a Linear project to the trash, and `projectUnarchive(id)` restores it. The older `projectArchive` mutation is deprecated in favor of `projectDelete`, according to the linear-api skill reference in Anthropic's claude-tag-plugins repository. For project milestones, the Linear GraphQL API offers two read paths, `projectMilestone(id)` and the `projectMilestones` field on a project, plus `projectMilestoneCreate` to add one.

```graphql
projectDelete(id)
projectUnarchive(id)
project { projectMilestones }
projectMilestoneCreate(input: {projectId, name, targetDate})
```